A `spawn EACCES` error on Linux, raised when Claude Desktop tries to start the helper for OpenSSH prompts, is a reason to check whether the helper's folder is mounted `noexec`. On both macOS and Linux, **View details** on the error card gives that folder. Allow the helper there and ask the user to retry the SSH remote session. The card is titled "This computer won't start Claude's SSH sign-in helper", and the program to allow is `claude-ssh-askpass`.